Three developers at a game studio report that the coding tasks they hand to Claude never get going. The on-call engineer knows that the studio recently stopped putting git credentials on its servers and let Anthropic handle repository access instead, and he wants a quick way to tell whether that change is responsible.

The studio uses a Claude Code self-hosted environment (public beta on Team and Enterprise plans), where runners inside its network execute cloud sessions. The runners start with `--use-anthropic-git-proxy`, which enables the Anthropic git proxy. On such a runner, Anthropic decides for each session whether to serve its git, and a session that it doesn't serve fails to start. The engineer should open the runner's log and look for a git error that names an `api.anthropic.com` address containing `/git_proxy/`. That error is the sign of this failure.